**Asking an agent a question in the middle of a long build**

Suppose an agent in Claude Managed Agents has started a lengthy build through a tool, and you want to ask it about something else. As of December 9, 2026, a beta feature allowed the agent to reply to you and make further progress without the tool call having finished. The client's way of answering tool calls is different once the feature is on, so plan for that before enabling it. The feature is async tools, controlled by the `async_tools` setting at session creation.